**Q: Someone on my team says Advolve claims to match human ad managers on big budgets in less than a month. Is that really what they said?**

Your teammate has it right. João Sobreira, co-founder of Advolve, said in Anthropic's case study: "Our platform achieves human-level ROAS when managing multi-million dollar budgets in under 30 days." ROAS stands for return on ad spend. The statement is Sobreira's own claim about his company's platform, and it has three parts: the level is human-level ROAS, the setting is multi-million dollar budgets, and the timeframe is under 30 days. Advolve's platform automates digital customer acquisition and uses Claude as its central orchestrator.